The chief operating officer of a travel company is skeptical. His team wants to build an AI booking helper, and he asks whether anyone runs such a thing for real customers and what they gained.

Anthropic's "A guide to the anatomy of effective commerce agents", dated September 2, 2026, gives Anthropic's own account. Over the previous year, Anthropic had worked with retailers, marketplaces, travel, entertainment and telecom providers to build commerce agents using Claude. A commerce agent is one that simplifies buying and selling across an online catalog. The guide reported that these agents were in production and that enterprise customers had seen larger carts and more efficient seller operations when using them.

It also reported that the agents shared a simple architecture: Claude in an agent loop, equipped with a set of skills, tools and a strong eval suite.